The eval audit covers an eval's cases, runner and grader, and an eval that was not produced by `/claude-api build-eval` has not been through it. `/claude-api hillclimb` therefore runs the audit on such an eval before tuning the Claude-powered app. The checks in Step 0.5 of the hillclimb flow are only the must-pass subset of the audit; they are not the whole checklist.